**Q: If someone deletes a conversation in the new unified Claude experience, is the cloud session behind it gone too? I'm guessing all cloud sessions are handled alike.**

They aren't, because it depends on who started the session. In the new unified Claude experience on Enterprise plans (Chat and Cowork unified), Claude starts cloud sessions from a conversation when a task needs agentic work. When that conversation is deleted, whether by a member, by deleting its project, or under your retention period, those sessions are deleted too, transcripts included. The deletion finishes in the background after the conversation is removed.

Cowork cloud sessions that a member starts directly, including in a project, are different. Custom data retention doesn't cover them, and they are kept until the member deletes them.